**The `page` token is opaque**

`page` is an optional string query parameter of `GET /v1/compliance/organizations` (List organizations, in the Claude API's Compliance API). It carries an opaque pagination token, meaning a value that the client passes along without reading anything into it. The token is taken from the `next_page` field of a previous response. Clients should not attempt to parse or interpret its contents, because the format may change without notice.